**Q: Claude Code is ignoring one of my marketplaces with "Its source doesn't match its extraKnownMarketplaces entry in user or managed settings." What two things is it comparing?**

It compares the marketplace's entry in `~/.claude/plugins/known_marketplaces.json` with the declaration of the same name under the `extraKnownMarketplaces` setting in your user or managed settings. When they differ, Claude Code reports the marketplace (the catalog your plugins install from) as `is added but ignored`, and the marketplace and its plugins stop loading.

Make the two agree in either direction: re-add the marketplace from the source that the settings declare, or change the declaration. Adding it again from the mismatched source won't work, because `claude plugin marketplace add` refuses the same mismatch with a `Cannot add marketplace` error.